Proving an app's integrity to Anthropic and renewing its 1-hour tokens both happen automatically when an iOS or macOS app uses App Attest with the Claude API. A developer planning the work can leave attestation code off the task list, because the Claude for Foundation Models Swift package attests the device on first use and asks for a replacement whenever a token expires. The plan should account for the package being a beta: it needs the OS 27 betas, and API changes are possible during the beta period.